An internal assistant on the Claude API gets a rush of questions, sits idle for twenty minutes, then gets another rush. The default prompt cache lifetime is 5 minutes, so each rush starts cold. The team can send a `max_tokens: 0` request just under that TTL, or adopt `ttl: "1h"` and send it less frequently. Had questions come more often than every 5 minutes, they would have kept the cache warm themselves, with no need for scheduled re-warms.